Someone who wants to look through print products, set one up, see its price, check shipping estimates and keep track of orders can do all of it in conversation with Claude, without switching to another window. The integration that makes this possible carries Print.com's online-print platform into Claude. It appears on the Claude marketplace as the Print.com connector, and its publisher is Print.com BV.